**Q: New to all this. If I just have general questions about contract testing or can-i-deploy, which part of the Swagger Contract Testing plugin handles them?**

That is the role of the pactflow skill. In Swagger Contract Testing, a plugin in the Claude marketplace, pactflow is described as the expert assistant for PactFlow and Pact contract testing. It is meant to be used whenever the user mentions topics such as PactFlow, Pact, contract testing, consumer-driven contracts, provider verification or can-i-deploy. It is one of seven skills in the plugin. The other six have narrower jobs, such as generating specs, parsing specs into Drift test cases, or checking test coverage.